**Where Zoom chatbot requests go, and where the specification lives**

`https://api.zoom.us/v2` is the address that endpoint paths such as `/im/chat/messages` are relative to. The canonical definition of those endpoints is an OpenAPI JSON document at https://developers.zoom.us/api-hub/chatbot/methods/endpoints.json. Both addresses belong to the Zoom Chatbot API, and both are recorded in `chatbot.md`, a reference file in the rest-api skill of the Zoom plugin. That plugin is a partner-built Claude plugin in Anthropic's `knowledge-work-plugins` GitHub repository.